Over the winter break, a university's course-scheduling agent was put on hold. Soon after staff switched it back on, the draft timetables from several sessions were gone, although nobody had deleted anything.

The explanation is idle time. On a self-hosted Claude Managed Agents server, idle time can keep counting while an agent is paused. A session that has passed its idle limit can lose its `/workspace` volume soon after the unpause. Docker Compose takes the limit from `CMA_SANDBOX_WORKSPACE_KEEP` in `.env`, 7 days by default, and Kubernetes uses `dispatcher.retentionDays`.

Next time, an administrator can reset the idle time first. That means waiting for the agent's status to be `paused` and then, just before unpausing, sending an update session request with no changes to each session that is idle or `paused`.